**If I use both the `ant` CLI and the Ruby SDK with Claude Managed Agents, which one is responsible for what?**

The recommended split is by plane. The `ant` CLI owns the control plane, meaning the creating and updating of agents and environments. You describe them in version-controlled files and sync those files with `ant apply`.

Your application code owns the data plane, meaning the running of sessions. In Ruby, that is `client.beta.sessions.create` called with the agent ID you stored after the agent was created.

As a practical test, a change to an agent's model, system prompt or tools is a control-plane job, so edit the file and run `ant apply`. Starting work in response to a user request is a data-plane job for your Ruby code, which references the existing agent and does not create a new one.